Two words placed at the beginning of a prompt, "use usafacts", tell Claude to draw on government data organized by USAFacts. The phrase can open any prompt, and the user's question follows it:

```
use usafacts How is the population in my state changing?
```

This opening phrase is the instruction given in the Claude marketplace listing for using the USAFacts Government Data Connector.